**Q: I assumed PR Steward's GitHub token gets dropped into the sandbox so that `git` can use it. Is that how it works?**

No. PR Steward, the agent that works on your team's open GitHub pull requests, acts as a GitHub App, and in an Anthropic-hosted environment the app's token is kept outside the session's sandbox. The session can still work with GitHub because of how its traffic is routed. By default, the `gh` and `git` requests that the session makes go through Anthropic's service, and that service adds the token to them. This arrangement describes sessions in an Anthropic-hosted environment. If your team runs PR Steward in a self-hosted environment, look at the setup for self-hosted sessions separately.